**Programmatic tool calling and three features with the same footprint**

Programmatic tool calling is available in exactly the places where the Files API, code execution and Agent Skills (Messages API) are. All four are generally available on the Claude API and Claude Platform on AWS. Microsoft Foundry also has them at general availability, but only for deployments of the Hosted on Anthropic type; Hosted on Azure responds with a 400. Neither Amazon Bedrock nor Google Cloud Vertex AI supports any of the four.